Yuki maintains an open-source charting library and lists her GitHub address on her Claude page. A few months ago a small tick sat beside that link, and today it is gone, although she hasn't touched anything.

The tick is the check mark for the GitHub link on a Claude profile, and it lasts 90 days. After that, she can verify again: she clicks "Verify" and signs in to GitHub, the same steps that added the mark the first time.

Expiry isn't the only way to lose it. Changing or removing the GitHub link also removes the check mark. A profile holds one GitHub link, alongside one each for X, Threads, and a website, and adding or changing links requires a paid plan. Claude profiles are in beta on Ultra plans and aren't available in Claude Mobile.